Before a solution to a Model Context Protocol (MCP) transport issue is defined, the Transports Working Group aligns on the problem itself and on the requirements that come with it. A contributor starts that alignment by writing a core problem statement and placing it in the group's GitHub repository, `modelcontextprotocol/transports-wg`. Because work opens this way, the group's process is called a problem-first workflow.